**Got `available_on_other_model` on a refusal. What do I change in the retry?**

With Resumable Messages (beta on the Claude API, header `resumption-2026-10-08`), that value of `stop_details.resumption.type` means another model can handle the refused turn. Send the request again within 5 minutes, with these changes:

1. Copy the token from `stop_details.resumption` into the request's `resumption.token`.
2. Point `model` at a model that a fallback credit retry allows.
3. Omit `fallbacks` from the retry.

You also decide what `messages` holds. End it with all the turn's complete blocks to have the other model take over, or include none of them to have it start again.